**Incident write-up: a Claude assistant that waited on a stalled call**

*This scenario is illustrative.*

**What happened.** A travel-planning assistant on the Claude API ran an agent loop while a customer watched the screen. One call stalled and the task hung until the customer gave up.

**What was in place.** The team had lowered effort (how many tokens the model spends) and trimmed the prompt. It had also started showing the model the elapsed time on each turn. No task timeout existed.

**Why those measures did not help.** Effort and input trimming, like model selection and turning thinking off, shorten the typical task and the 90th percentile. They set no bound on p99, the slowest tasks. Bounding those falls to limits, retries and hedges, and the right one follows from the cause of the slowness, which here was a stall.

The elapsed-time display is a signal: the model can read it and pace itself, but nothing enforces it, and it does not hold when a call stalls. Its counterpart for seconds is a stop, a task timeout that the application's code enforces.

**Why seconds.** The unit of a limit should fit the problem. A waiting user calls for a limit on seconds. A limit on calls suits runaway loops and a limit on tokens suits replies that run long, and neither described this failure.

**Change made.** The team added a task timeout in code and kept the clock. Dropping the clock would have left a stop alone, which ends a task without an answer. With both, the model can see time passing and finish early, and the timeout covers stalls.